An error from a Managed Agents (beta) configuration that asks for fast mode on Claude Opus 4.7 or Claude Opus 4.8 is expected, because neither model offers that mode any longer. The cause is `speed: "fast"` in the `model` object. A developer who still wants the mode can move to Claude Opus 5.5, which supports it on the Claude API, with `{id: "claude-opus-5-5", speed: "fast"}`.